Most chats with a game localization agent are short terminology questions, and only a few start a full script export that takes minutes. The developer sends one fixed tool list on every request and assumes that only the export requests count as special.

The export uses async tools on the Messages API, where the app declares the wait tool in `tools` and answers a slow call with a `tool_result` block whose `status` is `"running"`. The feature's data handling terms apply to `/v1/messages` with the wait tool or with `status: "running"` tool results. Either one is enough, so a terminology request that carries the wait tool is covered too.

Under those terms, the requests are eligible for zero data retention (ZDR), with restrictions for Covered Models, but not on a message thread, which isn't ZDR eligible. They are not HIPAA eligible.